`sessions.create()` in Claude Managed Agents starts a session, and it needs the ID of an agent that already exists. The order is therefore fixed, with no exceptions: agent first, session second. `agents.create()` is setup work done once, in a setup script or a guarded Python block such as `if agent_id is None:`. The returned `agent_id` is stored, for example in a config file, an environment variable or a secrets manager. Each run loads it and creates only the session, and the hot path never begins with `agents.create()`.